**I modeled caching savings for Claude Sonnet 5.5 using a $0.20 cache-read price. Is my spreadsheet still right?**

It understates the saving. $0.20 USD per million tokens was Claude Sonnet 5.5's launch cache-read price; its current list price is $0.10 USD. The percentage that prompt caching saves moves with that price, which differs by model.

Anthropic priced the same three Claude Sonnet 5.5 triage sessions (5-minute cache, no pauses) both ways, comparing them with a bill that charges every input token at the input price. At list prices as of October 12, 2026, caching saved 86%, a factor of 7.3. At the launch cache-read price, the saving was 82%.